**Getting a skill generated under `skills/` in a new Claude Code plugin**

A Claude Code plugin keeps its prefixed skills in a `skills/` directory, where each skill is invoked with the plugin's name in front, as in `/my-tool:example`. To have a skill scaffolded there when you create the plugin, pass `--with skills` to the `claude plugin init` shell command:

```bash
claude plugin init my-tool --with skills
```

The plugin is written to `~/.claude/skills/my-tool/`, and the scaffolded skill sits under its `skills/` directory.